`configs` on the Claude API's browser toolset entry turns on member tools (individual browser actions) that are disabled by default. Four members start off: `javascript_exec`, `file_upload`, `read_console` and `read_network`. This entry enables the first:

```json
{"type": "browser_toolset_20260801", "configs": {"javascript_exec": {"enabled": true}}}
```

Switch a member on only when two things hold: your executor, the code that performs the browser actions, implements it, and the task requires it.